A print shop owner has asked Claude to check whether an automation service supports her job-tracking tool. The service's usual link is unreachable, the public listing has been checked, and it is still unclear where to look next. The discovery file of the build-connector skill in Anthropic's Small Business plugin names two addresses for this case:

```
zapier.com/llms.txt
zapier.com/.well-known/ai-catalog.json
```

The file describes these as Zapier's own machine-readable indexes of its discovery surfaces: the MCP, the SDK and the app directory. They are a map of where to look, not search tools themselves. They come last in the fallback used when the Zapier MCP isn't installed or reachable, and their purpose is to show Claude which surface to use.